Reserved `_meta` prefixes in the Model Context Protocol (MCP) 2026-07-28 are identified by their second label. `_meta` is MCP's metadata field, and a key's prefix is a series of dot-separated labels ending in a slash. Whenever the second label is `modelcontextprotocol` or `mcp`, the prefix is reserved for MCP use. That covers `io.modelcontextprotocol/`, `dev.mcp/`, `org.modelcontextprotocol.api/` and `com.mcp.tools/`. By contrast, `com.example.mcp/` is not reserved, because its second label is `example`.